**How to Gather Data for an S&P Global Corp Dev Tear Sheet**

The tear-sheet skill in the S&P Global plugin (Anthropic's financial-services GitHub repository) gives Claude six starting queries for a Corporate Development profile of an acquisition target. When results come back incomplete, Claude is told to break the queries apart and follow up. Results are written immediately to intermediate files in `/tmp/tear-sheet/`.

1. **Profile the target.** Query the business description, products, technology platform, headquarters, founding date, employees and sector. Write the result to `company-profile.txt`.
2. **Pull the financials.** Request the last 4 fiscal years and save the raw values to `financials.csv`. Only 3 years are displayed, and the earliest year serves solely to compute year-over-year (YoY) growth.
3. **Collect segments and customers.** Segment revenue covers the last 2 fiscal years, because YoY growth needs two. Write it to `segments.csv`, and skip that file if no segment data is returned.
4. **Map relationships and the competitive landscape.** Customers, suppliers, partners, competitors and technology vendors go into `relationships.txt`.
5. **Value the target against peers.** Use the user's own comparable companies if they were provided. Otherwise, identify 3-5 public peers with the competitors tool and pull EV/Revenue (NTM), EV/EBITDA (NTM), revenue growth % and EBITDA margin % for each, where EV is enterprise value and NTM means next twelve months. The target's multiples go to `valuation.csv` and the peer data to `peer-comps.csv`.
6. **Check ownership, data permitting.** This step has no file of its own. Any ownership data that is available is included in `company-profile.txt`.

The plugin's README states that the tear-sheet skill requires an S&P Global LLM-ready API subscription.